Before rewriting a set of instructions that Claude uses in Slack, Marguerite, an operations lead at an architecture firm, wants to see where they are in use so that she can warn the teams involved.

The instructions belong to a Bundle, and Anthropic's beta Claude Tag API records each attachment of a Bundle to a Slack channel or Slack workspace as a Bundle Target. List Bundle Targets returns them:

```http
GET /v1/organizations/claude_tag/bundles/{bundle_id}/targets
```

Results are ordered newest first by `created_at`, so the most recent attachments come at the top. The list has one limit that matters for her check. Only channels and workspaces that the organization owns appear in it. If the Bundle is attached to anything else, no Bundle Target exists for that attachment, and Marguerite will not find it in the response.